**Finding the real source for a placeholder**

Carlos checks his plugin's own folder, and the suggested install line for his README reads `<owner>/<repo>` where an address belongs. He isn't sure what goes there.

The line comes from the `Advice` block of Claude Code's `claude plugin validate` (v2.1.295 or later), which flags a README with no marketplace install line. The fix depends on where the marketplace lists the plugin:

* From a directory inside the marketplace's own directory: validate the marketplace's directory instead.
* From somewhere else, such as a GitHub repository: fill in `<owner>/<repo>` by hand.

On a run against the marketplace's directory, Claude Code takes the source from the `origin` remote of the `.git` directory at the top of that directory. If it can't use that remote, for instance because none exists, replace the placeholder with the marketplace's source yourself.

```bash
claude plugin validate ./acme-tools
```